The two Haiku versions, Claude Haiku 4.5 and Claude Haiku 5.5, differ in what the Claude API's beta advisor tool allows them to do. The tool pairs an executor model, which carries out the task, with an advisor model, which supplies guidance mid-generation. Claude Haiku 4.5 works as an executor, yet no executor lists it as a supported advisor, and that includes Claude Haiku 4.5 itself. Claude Haiku 5.5 (`claude-haiku-5-5`) can take the executor role and can also advise some executors, though not all of them.